The owner of a small bakery renamed his business last spring, yet Claude keeps using the old name in the drafts it writes for him. He wants to fix the mistake once and stop correcting it in every conversation.

The fix is in Claude's Memory settings. According to Anthropic's announcement of August 25, 2026, everything Claude remembers is kept in a list of files under Topics, and the user can read, edit, or delete each one. The files are short. He opens Settings > Memory, finds the file under Topics that holds the old name, and changes it. Anthropic gives this very example: correct a company's old name in one file, and every conversation from then on gets it right.